Which number should a top-up start from? A beekeeping co-op's newsletter agent stopped at its $2.00 ceiling, the code tried $2.01, and the request was refused.

For a session budget on Claude Managed Agents (beta), the starting point is the session's reported `usage.list_cost`, its consumed cost at public list rates, and not the old `max_list_cost`. Two effects explain this. The model request that crossed the cap ran to completion, so the session usually pauses a fraction past the old cap. The reported figure is also rounded to whole cents, so it can sit slightly under the exact cost that the update check uses. The new cap has to be strictly greater than that exact cost, or the update returns a 400 error. If the session reports 204 cents, the co-op should send an `amount` of `"205"` or more. Amounts are strings of US cents.